Removing something from a Zoom immersive layout depends on what was drawn. A video feed is identified by the participant's `participantUUID`, and an image by the ID that `drawImage` handed back when it was added. The embedded webview needs no argument, per TypeDoc v0.16.36 as cited in the Zoom plugin's guide. The matching Zoom Apps SDK Layers API calls are `clearParticipant({ participantUUID })`, `clearImage({ imageId })` and `clearWebView()`. For example, an image is drawn and removed like this:

```javascript
const { imageId } = await zoomSdk.drawImage({ imageData, x: 0, y: 0, zIndex: 0 });
await zoomSdk.clearImage({ imageId });
```